A new student in a consumer protection clinic complains to the clinic director that writing down every client phone call feels like busywork. The director wants concrete reasons to give him.

The README for the `client-comms/` folder in Anthropic's legal-clinic plugin (Claude for Law School Clinics) lists four. The first is malpractice defense: a statement that "we communicated X on date Y" needs a record behind it. The second is continuity at handoff, when a case passes to another student. The third is pattern visibility, meaning trends in contact show up across entries. The fourth is client file retention: the README says law school clinics have retention obligations, and the communication log counts as part of the complete file. The director can tell him that recording each call in the case's `log.md` serves these purposes.